Every message, whether its content starts out as a string or as a list, is rewritten into one consistent shape in the Claude Cookbook's January 2026 Python recipe on session memory compaction. That shape is a content list of text blocks, as below. The reason is prompt caching: on the Claude API, it works only if consecutive requests share an identical message prefix structure, so the recipe normalizes the format for consistency.

```python
{"role": msg["role"], "content": [{"type": "text", "text": text}]}
```